The rule engine of Anthropic's cookbook "Content policy enforcement with Claude", the plain Python component that produces moderation verdicts, supports rules scoped to placement, such as "only in New Jersey". When the model couldn't determine something that a rule needs, the submission goes to human review instead of getting a guess. Re-checking content under a different placement or a new ruleset version costs nothing.